**Q: Hi! Two quick ones about Claude Desktop admin settings. Is there a switch for scanning the skills our people write themselves, and one for whether projects are allowed? We use a JSON file, not MDM.**

Both exist, and both arrived in Claude Desktop v4.4212.0 (2026-10-29) as boolean managed configuration keys. `skillScanningEnabled` covers scanning of user-created skills and was marked Beta in that release. `projectsEnabled` is the one that allows projects.

In the JSON form, which local files and bootstrap remote configuration use, the two keys go inside the `workspace` object:

```json
{
  "workspace": {
    "skillScanningEnabled": true,
    "projectsEnabled": true
  }
}
```

The names inside `workspace` match the MDM key names, so a later move to plist or registry deployment would use `skillScanningEnabled` and `projectsEnabled` as well.